At a tutoring center, plenty of parents book a trial lesson, but only one in four of them goes on to enroll. The manager wants to know how much that leak matters. The growth-pulse skill in Anthropic's small-business plugin measures stage drop-off, the share of what enters a sales funnel stage that the stage loses.

Its default thresholds are green when no single stage loses more than 50%, yellow when one stage loses 50% to 70%, and red when one stage loses more than 70%. The trial lesson stage loses 75%, so it is red. The skill's thresholds file says a red stage drop-off is "almost always the highest-value finding in the pulse," the pulse being the skill's report. The cutoffs are small-business defaults, to be tuned to the owner's actual targets.